**Claude for Government** is the sender shown on a set of emails that Anthropic sends to administrators of the Claude for Government service. Release 2026.11.24.1 added these emails. They cover two subjects, service incidents and product updates, and they are addressed to administrators.